After you send a `user.define_outcome` event to a Claude Managed Agents (beta) session, the same event shows up again on that session's event stream. The returning copy is an echo, and it carries two values that the server added. A client that needs the identifier of its outcome (the graded goal it just defined) finds it there as `outcome_id`, alongside `processed_at`.